**Thinking appears after a migration without being requested**

Requests that omitted the `thinking` field ran with no thinking on Claude Sonnet 4.6. Sent to Claude Sonnet 5 through the Claude API, the identical requests can produce thinking blocks, because adaptive thinking is that model's default. A developer who wants no thinking at all on Claude Sonnet 5 has to say so explicitly by including the following in the request:

```text
thinking: {type: "disabled"}
```